Years from now, could Lin change her mind and withdraw permission for a chart template she gave to Anthropic's claude-tag-plugins project? She is a data analyst, and she also wonders whether others may alter and share it, or owe her a fee.

Section 2 of the project's Individual Contributor License Agreement (CLA) v2.2, titled "Grant of Copyright License", settles this. She grants a perpetual, worldwide, non-exclusive, no-charge, royalty-free, irrevocable copyright license. It goes to Anthropic and to recipients of software distributed by Anthropic, subject to the agreement's terms and conditions.

Those parties may reproduce, prepare derivative works of, publicly display, publicly perform, sublicense, and distribute her Contributions and such derivative works. Because the license is irrevocable, she cannot take it back. It is no-charge and royalty-free, so no fee is due, and it is non-exclusive, so it does not give them sole use.